Three Linux VMs are reserved for connecting a climbing-gear manufacturer's warranty database to claude.ai, and the project plan says "run the install commands on all three, then close the ticket." Two parts of that plan need changing for a Claude Enterprise MCP tunnel on Docker Compose.

First, the files that the commands produce (`.env`, `docker-compose.yaml`, and the `config` and `data` directories) form a reference deployment. The manufacturer is responsible for adapting it to its own security requirements, so the plan needs a review step before sign-off.

Second, the full install runs on one host only. The engineer sets up the first VM with these files. For the other two, she follows the add-a-host procedure, which applies when another host joins a running Docker Compose install and which copies the first host's files. Each VM needs Docker Compose 2.24 or later.